**Q: One of my disposals in TRES Finance already has a lot assignment. What happens to it when I set new ones on the same disposal?**

It gets replaced. Lot assignments are spec-ID rules, which name the acquisition lot used for a specific disposal. The `setSpecIdRules` mutation takes a `subTransactionId` and a list of `SpecIdRuleInput` rules, and it replaces all existing rules for that outflow sub-transaction. The tres-cost-basis skill in the TRES Finance plugin for Claude Code tells Claude to always confirm with the user before running it.

```graphql
mutation SetSpecIdRules(
  $subTransactionId: ID!,
  $specIdRules: [SpecIdRuleInput]!
) {
  setSpecIdRules(
    subTransactionId: $subTransactionId,
    specIdRules: $specIdRules
  ) {
    success
  }
}
```